A tutor-matching startup is adding Zoom calendars to its product, and its engineer, Lucas, is puzzled that the calendar permissions seem to come in near-identical pairs. He asks whether the admin versions list extra calls.

They do not. The Calendar category in the Zoom plugin's classic OAuth scopes reference, found in Anthropic's knowledge-work-plugins repository, has four scopes, which are named permissions an app requests. `calendar:read` and `calendar:read:admin` are both described as "View calendar". `calendar:write` and `calendar:write:admin` are both described as "Manage calendar". Each `:admin` scope lists the same set of associated APIs as its non-admin counterpart, only in a different order: 12 for the read pair and 16 for the write pair. Comparing API lists therefore helps Lucas choose between read and write, but it does not separate an admin scope from its counterpart.